For a quick look at whether your own bucket is working in the Enterprise Frontier Safeguards beta, the Claude Console lists a status per bucket. That status may lag behind a real failure, because an inconclusive daily check by Anthropic doesn't update it. To find the list, go to https://platform.claude.com/data-controls/retention, the Data retention page, make sure **Organization** is selected at the top, and read the entries under **Storage destinations**.